**The calls × TTFT term and agent loop efficiency**

Calls × TTFT is the part of an agent's latency that comes from how often it calls the model. TTFT, time to first token, is how long it takes to see any response from the model, and each call on the Claude API incurs it. An agent needing five calls to answer pays five TTFTs, plus the time spent waiting on tools between them. Agent loop efficiency is the group of latency levers aimed at this term: make fewer calls, and parallelize the calls that have to stay.